**Sticky routing can delay getting a stored thread back**

Sticky routing is a server-side fallback behavior on the Claude API that starts once a create request, or a request without `thread`, falls back. For about an hour, later create requests for the same conversation that include `fallbacks` might skip the requested model and go directly to the fallback model. For message threads (beta, `message-threads-2026-08-12`), none of those turns is stored, and every answered one resets the hour. You might therefore upload the full conversation each turn. Organizations or workspaces with zero data retention or customer-managed encryption keys are exempt.